In a Slack Connect channel shared with another company, Claude Tag, once turned on there, gives Claude the connector credentials from bundles attached directly to that channel, including bundles attached before the sharing began. Bundles attached specifically for Slack Connect channels count too. Claude can use these credentials for anyone it answers there, the other company's people included. Before sharing a channel that already has bundles, an admin should check its **Claude's access** table and remove the channel from any bundle not meant for them.